A technology reporter drafting a story on AI infrastructure remembers that Anthropic and AWS were building one very large machine together, but she can't recall its name or what it was made of. She is thinking of Project Rainier. On December 3, 2024, Anthropic said it was collaborating with AWS to build it, and described it as "an EC2 UltraCluster of Trn2 UltraServers containing hundreds of thousands of Trainium2 chips."

That description has three layers she can report in order. The whole system is an EC2 UltraCluster, the cluster is made up of Trn2 UltraServers, and those servers hold the Trainium2 chips, which Anthropic called AWS's most advanced AI chip. Anthropic gave the chip count only as hundreds of thousands, and it spoke of the build as work under way on that date.